A developer building on Claude Managed Agents can't currently give an agent the client toolset that has Claude click, read, and navigate webpages in an application-run browser. That toolset is offered through Messages API requests, but Managed Agents doesn't have it at present. The feature in question is the browser use tool, identified by the type `browser_toolset_20260801`.